Why might requests that passed on Claude Haiku 4.5 start failing once the same harness targets Claude Haiku 5.5? One cause is an edit to content that sits before a thinking block. The newer model verifies that this earlier content is unchanged, and the older model does not. Testing on 2026-10-14 showed three outcomes for an edited history on the Claude API, depending on `prefix_mismatch_behavior`: a `thinking_mismatch_allowed` entry when it was unset, a `prefix_binding_mismatch` drop under `"drop_block"`, and a 400 under `"error"`. This verification is preserved thinking's prefix check.